`compaction_control=` was the tool runner's argument for client-side compaction in the `0.x` Anthropic Python SDK. Version 1 removed it, along with the `CompactionControl` dict. Its replacement is server-side compaction, configured through `context_management` with the `compact-2026-01-12` beta, which summarizes the conversation inside the API. The trigger threshold must be at least 50,000 tokens.

```python
runner = client.beta.messages.tool_runner(
    ...,
    betas=["compact-2026-01-12"],
    context_management={
        "edits": [
            {"type": "compact_20260112", "trigger": {"type": "input_tokens", "value": 100_000}}
        ]
    },
)
```